**Q: Where do I tell Claude Code to use our Google Cloud project, with the Anthropic managed service? And how would I roll it out to everyone?**

With Claude Code 2.1.307 or later, add three variables to the `env` block of your user settings file, `~/.claude/settings.json`:

```json
{
  "env": {
    "CLAUDE_CODE_USE_ANTHROPIC_GOOGLE_CLOUD": "1",
    "ANTHROPIC_GOOGLE_CLOUD_PROJECT": "my-project-id",
    "ANTHROPIC_GOOGLE_CLOUD_WORKSPACE_ID": "wrkspc_01AbCdEf23GhIj"
  }
}
```

Substitute your own IDs. The first variable routes model requests to Claude Models on Google Cloud (Anthropic managed), and the other two name the project and workspace. If the file already exists, keep its other settings and add an `env` block when there isn't one. For a team, place the same block in a managed settings file on each developer's machine. Restart Claude Code after changing a variable.